The platform clients of the Claude SDKs are copies of one another, according to the CLAUDE.md file of anthropics/anthropic-sdk-typescript. The reason it gives is that each client resolves credentials and translates requests. The file describes the stable and beta code in the same terms, as parallel copies. In the TypeScript repository the platform clients sit in `packages/{aws,bedrock,foundry,google-cloud,vertex}-sdk`.